**Q: I'm new to the corporate-legal plugin and about to try a tabular review on our data room. What will it ask me first, and is there anything I should know about a big document set?**

Step 0 of the tabular-review skill in Anthropic's claude-for-legal repository has Claude confirm three things: the documents, the schema (the columns you want answered) and the output. For the documents, Claude asks where they are and how many there are. They can come from a VDR MCP connection to your data room (Box, Datasite, iManage), a local folder, a Google Drive folder or a list of files. If there are more than 200 documents, the skill tells Claude to warn that the review will take a while and to offer to start with a materiality-filtered subset.